**`max_tokens` and other stop reasons with an unfinished server call**

`max_tokens` is one example of a `stop_reason` other than `pause_turn` or `tool_use` in the Claude Messages API. When you use async tools and a response with such a value has an unfinished server tool or MCP connector call, leave that response out of `messages`. A call is unfinished when its `server_tool_use` or `mcp_tool_use` block has no result later in the response.